**When a question needs a chain of searches**

Some questions call for several searches that build on one another, a look at the topic from more than one angle, and an orderly pass through whatever remains unanswered. Claude can handle this process agentically: it chooses its next line of investigation itself and examines the different angles automatically. The Claude app feature that does this is Research. It is offered to Pro, Max, Team, and Enterprise users on web, desktop, and mobile, and it depends on web search being enabled.